**Q: Reviewing the Zoom plugin's sample recording class. Am I reading it correctly that the state checks accept both plain strings and the SDK's `RecordingStatus` values?**

You are reading it correctly. The example `RecordingManager` class, in the Zoom plugin's cloud recording guide for the Zoom Video SDK for Web in Anthropic's knowledge-work-plugins repository, makes two comparisons in each check. `isRecording()` compares the stored `currentStatus` with the string 'Recording' and with `RecordingStatus.Recording`. `isPaused()` does the same with 'Paused' and `RecordingStatus.Paused`. `RecordingStatus` is imported from `@zoom/videosdk`.

```javascript
isRecording() {
  return this.currentStatus === 'Recording' ||
         this.currentStatus === RecordingStatus.Recording;
}

isPaused() {
  return this.currentStatus === 'Paused' ||
         this.currentStatus === RecordingStatus.Paused;
}
```

Either match makes the method return true.